**Why the "auto-compact is off" hint appears only sometimes**

Claude Code v2.1.235 and later can append `· auto-compact is off · /config to turn it on` to its `Context limit reached` line; earlier versions never did. The suffix is offered only where changing `/config` would actually work. Auto-compact disabled through `DISABLE_COMPACT` or `DISABLE_AUTO_COMPACT` produces no suffix, and neither does a `false` value from project settings, managed settings or another scope with higher precedence. You see it when auto-compact is off in your user settings, which is where the **Auto-compact** toggle in `/config` stores its value, under the key `autoCompactEnabled`.